The audience claim (`aud`) of a Claude Tag identity token appears on the wire as a JSON array with one element, which is standard for a JWT (JSON Web Token). For that reason the `anthropics/claude-tag-wif-gateway-sample` code relies on the library's audience check rather than comparing raw claim text. The Claude Tag documentation recommends this approach, and the value being checked is the audience that the organization registered for its gateway.